**Q: `matchDeniedModels()` gave me `false` for a model. So I'm clear to use it, right?**

Not necessarily. In the TypeScript Agent SDK, `matchDeniedModels()` reports only which of the models you pass are blocked by a `deniedModels` list. A `false` doesn't mean the model is allowed, because Claude Code also checks aliases and model overrides.

```typescript
function matchDeniedModels(
  models: readonly string[],
  deniedModels: readonly string[] | undefined
): Promise<{ denied: boolean[]; warnings: string[] }>;
```

The `denied` array holds one Boolean per model, and a value is `true` when an entry in the list blocks that model. Look at `warnings` as well: it flags input that was ignored and entries that block more or less than they appear to. The function is alpha and requires Agent SDK v0.3.323 or later.